# Troubleshooting a Syllabus Dependency Map in Claude

Claude can draw a course as a dependency graph in chat, tagging weeks by whether prerequisites lock them in place. The entries below cover questions that come up along the way.

**The request did not ask for structure.**
Wording shapes the result. The phrase that gets a graph is "which topics depend on which." It asks Claude for the structure of the course, and a graph is the form that shows where a sequence can flex. Rephrase the request around that question.

**The syllabus is not finished, or is only a rough outline.**
Claude needs the working syllabus attached to the chat, for example as a PDF, but a polished version is unnecessary. Topic names with their week numbers give Claude enough to map.

**The suggestions for other orderings could be more specific.**
Say which book the course uses. Claude's guidance on alternative orderings gets sharper once it knows the specific textbook being taught from.

**A week is tagged flexible, but moving it would break the course.**
The locked and flexible tags are Claude's own interpretation, drawn from prerequisite logic and the way standard textbooks order the material. A dependency that exists only in one teacher's course can be missing from that interpretation. Typical cases are a problem set that assumes a week's content, or a concept that class discussion later builds on. Review each flexible tag against direct knowledge of the course before changing the order, and where the teacher's judgment differs from Claude's tag, go with the teacher's course-specific knowledge.